**Planning note: changing the fallback model or the platform**

A team that uses fallback credit (beta header `fallback-credit-2026-07-01`) plans to update its models and add a second cloud. In this feature, a refusal's token is redeemed by retrying on a fallback model. Four points need review before the change.

**Is each model supported?**

| Family | Models |
|---|---|
| Sonnet | claude-sonnet-5-5, claude-sonnet-5-6 |
| Opus | claude-opus-5, claude-opus-5-5, claude-opus-5-6 |
| Mythos | claude-mythos-5-1, claude-mythos-5-2 |
| Fable | claude-fable-5, claude-fable-5-1, claude-fable-5-2 |

**Is the new fallback model permitted?** Permission is judged for each refusal. A retry on a model that isn't a permitted fallback for that refusal fails with ``fallback_credit_token: is not valid for model `{model}` ``. The client then moves to a permitted fallback model or resends without the token.

**Does the new model accept the same settings?** If the refused request used settings that the fallback model doesn't take, the error lists them: `fallback_credit_token: {fields} must be omitted from the retry to redeem the token`. The client removes those fields and reuses the same token. It also has to keep the `fallbacks` parameter off the retry, since a retry that sets it gets ``fallback_credit_token: cannot be combined with `fallbacks` `` until the parameter is removed.

**What is the token bound to on the new platform?** The beta runs on the Claude API, Claude Platform on AWS, Microsoft Foundry, Amazon Bedrock, Amazon Bedrock (bedrock-runtime) and Claude Models on Google Cloud, both Anthropic managed and Google managed. Workspaces don't exist on Amazon Bedrock or on the Google managed offering, so tokens there are bound to the caller identity. Retry workers on those platforms need the same identity that sent the refused request.